**Opening a menu hidden behind the other mouse button**

At a regional library, the circulation software offers its renewal command only in a menu that opens with the second mouse button. Kwame, the systems librarian, is building an automation with Claude and has to support that action.

He needs `right_click`, a tool in the `computer` toolset of the Claude Messages API. Its input type, `ComputerRightClickInput`, is described this way: "Click the right mouse button at the specified (x, y) pixel coordinate, or the current cursor position if `coordinate` is omitted."

For Kwame this means that the position is optional. A call that includes `coordinate` targets that pixel, such as a loan row on the screen. A call without it clicks wherever the cursor currently is. His code can pick out the request by looking for a `ComputerRightClickToolUseBlock`, which has `name: "right_click"` and `toolset_name: "computer"`.